**Claude Tag API bundle endpoint and headers**

The Claude Tag API (beta, Claude Enterprise plan) takes bundle requests at `https://api.anthropic.com/v1/organizations/claude_tag/bundles`. A bundle is the set of things Claude needs, which can be attached to a Slack channel. Requests that create or change one carry four headers: the content type, the API key, the API version and the beta name.

```bash
curl -X POST \
  "https://api.anthropic.com/v1/organizations/claude_tag/bundles" \
  -H "content-type: application/json" \
  -H "x-api-key: $ANTHROPIC_API_KEY" \
  -H "anthropic-version: 2026-10-21" \
  -H "anthropic-beta: experimental-claude-tag-2026-10-21" \
  -d '{"display_name": "Support tools"}'
```